**Q: Long reference pages put me to sleep. Can I pick up Claude prompting some other way?**

Yes. Interactive learners can begin with one of two prompt engineering tutorials from Anthropic instead:

- **GitHub tutorial:** an example-filled introduction to prompt engineering fundamentals, at https://github.com/anthropics/prompt-eng-interactive-tutorial.
- **Google Sheets tutorial:** a lighter-weight version of the same tutorial, presented as an interactive spreadsheet, at https://docs.google.com/spreadsheets/d/19jzLgRruG9kjUQNKtCg1ZjdD6l6weA6qRXG5zLIAhC8.

Choose GitHub for the fuller treatment and the spreadsheet for something lighter. One caution applies: the GitHub tutorial was written for Claude 3 models, so when its advice differs from Anthropic's "Prompting best practices" page, follow that page.